The idealista integration for Claude, which connects the idealista property service to Claude, accepts requests in two forms: voice and text. A user states what kind of property they want to buy or rent, and can then narrow the results. According to idealista's Claude marketplace listing, refining a search is done by telling Claude the specific requirements that the property should meet.